**Claude Science stalls after the sign-in was approved**

Sometimes the browser approval succeeds but the Claude Science desktop app (now closed) stays where it was, for instance when it runs on a remote server and the SSH tunnel doesn't bring the sign-in back. In a browser tab or the Windows app, the remedy is to carry a code over by hand. You approve access on the web, copy the entire code displayed, paste it into the app, and press **Continue** if nothing happens. To reach that code page, return to the sign-in screen and choose **Paste code instead** followed by **Open on web**.